**`rate limited until 3:14am` in Claude Code's `/usage`**

A message like `rate limited until 3:14am` in `/usage` says that Claude Code can't fetch your plan limits again before the stated time. It does not mean your work with Claude is limited. The retry key, `r`, brings back the same message if pressed earlier than that time. Pressed after the time has passed, `r` gets fresh data.